**Q: Beginner here. If I send Claude 1,000 tokens and it writes 1,000 tokens back, do both halves cost the same?**

No, the reply is the pricier half. For every Claude model in Anthropic's pricing table, an output token costs five times as much as a base (uncached) input token. Some examples in USD per MTok, meaning per million tokens:

| Model | Base input | Output |
| :--- | :--- | :--- |
| Claude Fable 5.2 | $8 | $40 |
| Claude Opus 5.6 | $4 | $20 |
| Claude Sonnet 5.6 | $2 | $10 |
| Claude Haiku 4.5 | $1 | $5 |

On Claude Sonnet 5.6, your 1,000 uncached input tokens come to $0.002 and the 1,000 output tokens come to $0.01, so output makes up five-sixths of that request's token cost.